Several managers at a publishing house share a workspace for working with Claude, and the operations director wants one person clearly in charge of it, with permissions set by role.

Anthropic's Claude Enterprise plan, announced on September 10, 2024, includes role-based access with fine-grained permissioning. With it, an organization can designate a primary owner for its workspace. Anthropic presents this as a way to enhance security and information management. The feature sits among the plan's enterprise-grade controls, alongside single sign-on (SSO) and domain capture, all aimed at managing and protecting a company's sensitive data. For the director, the step is to name a primary owner for the publishing house's workspace.